`anthropic.BetaSessionNewParams` describes a new Claude Managed Agents session for `client.Beta.Sessions.New` in the Anthropic Go SDK. Alongside `Agent`, which references an existing agent, it takes `EnvironmentID`, the ID of a previously created environment, assigned directly from `environment.ID`. It also takes `Title`, a session title wrapped in `anthropic.String`.

```go
session, err := client.Beta.Sessions.New(ctx, anthropic.BetaSessionNewParams{
    Agent:         anthropic.BetaSessionNewParamsAgentUnion{OfString: anthropic.String(agent.ID)},
    EnvironmentID: environment.ID,
    Title:         anthropic.String("Quickstart session"),
})
```